An administrator at a logistics firm never set up Claude Science. He is surprised to find a developer letting Claude work on a build server from an ordinary chat.

This is the default behavior on Team and Enterprise plans. Outside HIPAA organizations, SSH is on even when Claude Science hasn't been set up. If the organization uses **Chat and Cowork unified** or Cowork in the cloud, a member who adds an SSH connection in the **Code** tab of the Claude desktop app can let Claude use that machine in chats and tasks.

It deserves his attention because shell commands over SSH run as the member with no sandbox. To block SSH in chats and Cowork tasks, he turns off **SSH in chats**, if his organization has it, in **Organization settings > Capabilities**.